**The values of `action` in a Claude Tag rule event**

*I'm building a little dashboard of our Claude Tag domain entries from the Activity Feed. I figured an entry either allows or blocks, so I was going to filter on "allow" and "block". Will that cover everything?*

It won't, because there are three values and the blocking one has a different name. In `ccr_agent_proxy_rule_created` and `ccr_agent_proxy_rule_updated`, the `action` field is one of these:

* `allow` for an allow entry
* `deny` for a block entry
* `require_approval` for an entry that requires approval

Filter on `deny` for block entries, and add a third category for `require_approval`. The value describes the domain entry after the change. These events cover edits in claude.ai and through the Claude Tag API, which is in beta for Claude Enterprise organizations only.